# How to add a request header to a Claude custom connector

A custom connector links Claude to a remote Model Context Protocol (MCP) server by its URL. If the server expects a fixed credential such as an API key instead of OAuth, you supply it as a request header. Claude stores the header and sends it on every request to the server. Request headers are available on Free, Pro, Max, Ultra, Team, and Enterprise plans.

These steps apply where the **Add custom connector** dialog shows **Request headers**:

1. Open **Request headers**.
2. Pick a header name. The list has standard authentication and routing names, including `authorization`, `x-api-key`, and `x-auth-token`, and any connector can use them. To type another name, choose **Custom header**. Anthropic must have approved that name.
3. Type the value in the exact form that the server expects to receive.
4. Decide whether the header is **Required**. If a required header has no stored value when Claude connects, the connection fails. If an optional header is empty, Claude leaves it out of the request.
5. Repeat for other headers, up to four in total, then click **Add**.

Step 3 needs care with bearer tokens, because Claude puts no scheme or prefix in front of a value under **Request headers**. Typing `Bearer your-token` produces:

```
Authorization: Bearer your-token
```

Typing only `your-token` produces:

```
Authorization: your-token
```

Most servers that use bearer tokens refuse the second form, so type `Bearer `, with its trailing space, and then the token.